"How many tickets does our team have?" A studio director asks this before a planning meeting, and her assistant Wen looks for a single number in Linear's API.

Ordinary lists do not offer one. In the Linear GraphQL API, list fields are connections (paged lists), and the linear-api skill's reference in Anthropic's claude-tag-plugins repository states that they expose only `edges`, `nodes` and `pageInfo`. No Linear connection type has a `totalCount`. To get a count, Wen has to paginate through the list, feeding `pageInfo.endCursor` into `after`, and add up the `nodes` from each page.

There is one exception. The search payloads `searchIssues`, `searchProjects` and `searchDocuments` do return `totalCount`. Had the director asked how many issues match a search term, Wen could have read that field from `searchIssues` directly.